**Curious what happens on the AWS side when "Test setup" gets pressed for an Enterprise Frontier Safeguards bucket. Which role does the checking, and what can it touch?**

The role for "Test setup" in the Claude Console, and for later checks, is `anthropic-efs-${RoleDigest}-verify`, where `RoleDigest` is the 20-character parameter of the Enterprise Frontier Safeguards CloudFormation stack. Under `verify/` and `safeguards-data/verify/` it can write, read and delete test objects and their versions:

```yaml
Action: ["s3:PutObject", "s3:GetObject", "s3:GetObjectVersion", "s3:DeleteObject", "s3:DeleteObjectVersion"]
```

The verifier also reads the bucket's configuration. In addition, it may read the inventory report manifests, the `manifest.json` and `manifest.checksum` files, under `inventory/` and `safeguards-data/inventory/`. That `ReadInventoryManifests` statement was unused when the template was written and is present so that a later use needs no update.